The Claude Managed Agents sandbox is where the participant's inventory agent runs in the StockPilot workshop from Code with Claude 2026. It is an isolated container, one per session, with the uploaded CSVs available at `./data/`. The sandbox has no access to the participant's machine. Inside it, the agent has `agent_toolset`, which provides Bash, file read/write and Task.